"ASSUME INTERRUPTION" is the final clause of the memory protocol, the system prompt instruction that the Claude API injects when a request includes the memory tool. It reads:

```text
ASSUME INTERRUPTION: Your context window might be reset at any moment, so you risk losing any progress that is not recorded in your memory directory.
```

Two numbered steps precede the clause. Step 1 directs Claude to use the `view` command, which displays a directory or file, to check for earlier progress. Step 2 covers working on the task while recording status, progress and thoughts in memory.